**Overheard at a standup: two developers discuss a stalled Claude Fable 5.1 batch job**

**Priya:** The nightly cleanup agent quit at step three. Its last line was "Next, I'll update the imports."

**Tomás:** Claude Fable 5.1 sometimes does that. It announces a step without taking it, or asks "Shall I apply this?" about something the request already covered, and then someone has to type "continue" or "go ahead." For pair programming and other human-in-the-loop work that's a good fit. Complex asynchronous jobs need a nudge in the system prompt.

**Priya:** Should I write out a detailed procedure?

**Tomás:** Probably not. It can run very long tasks with little guidance on method, especially when the goal is clear. Two prompt additions target the early stop. One tells it not to ask about requested work and to carry out the next steps it states. The other, headed "# Delivering work", makes the request the scope of the deliverable. Use both, or only the first if length is tight, since that one retains most of the effect.

**Priya:** Can I reword the first one's opening?

**Tomás:** Keep it as written: "You are operating autonomously. The user is not watching in real time and cannot answer questions mid-task, so asking 'Want me to…?' or 'Shall I…?' will block the work." Saying the user isn't watching does much of the job. Confirmations we still need get listed in a sentence after it.

**Priya:** Won't it guess on vague tickets?

**Tomás:** It can become less likely to ask, so we check that on our own tasks. The second addition has it make routine judgment calls itself and check in only when the readings imply materially different work. A real problem gets a sentence or two while it keeps building under stated assumptions, and a requester who reaffirms receives the full request.